**Q: I just got admin access in Claude for Government, and there seems to be a Config page at the tenant level. Is that something I'm supposed to be using?**

That depends on your role. The tenant-level Config page in Claude for Government is built for tenant administrators, the people who set product settings and enforce them across every organization in their tenant. If you are responsible for how the product behaves across all of those organizations, this page is yours, and you will find it under **Settings > Config** in the tenant view of the admin portal. Organizations have a Config page of their own that works the same way and lists the same settings, but the tenant-level one is aimed at whoever governs the whole tenant.